**Q: Sticky comments stopped updating properly after I added my own `github_token` to the Claude workflow. I suspect the token is the cause. Am I right?**

Yes, a custom token has that effect. The `use_sticky_comment` feature of Claude Code Action (`anthropics/claude-code-action`) only works with claude[bot] authentication, which is the action's built-in authentication. Providing a `github_token` makes the action use that token instead, so comments are posted under a different username. Sticky comments expect the claude[bot] username, and with a custom token they won't update properly. Unless you are using a custom GitHub App, removing `github_token` from the workflow file restores posting as claude[bot].